**Q: A single `if` handled one `pause_turn`, but Claude paused again. How do I keep continuing in Python without a `while True` that might never exit?**

Cap the number of requests. The Claude Messages API returns `pause_turn` when a server-tool loop reaches its iteration limit (default 10). This function resends the paused content, carries any container ID forward so files survive, and exits on the first other `stop_reason`:

```python
def continue_until_done(client, user_query, tools, max_requests=5):
    messages = [{"role": "user", "content": user_query}]
    container_id = None

    for _ in range(max_requests):
        response = client.messages.create(
            model="claude-opus-5-6",
            max_tokens=4096,
            messages=messages,
            tools=tools,
            container=container_id,
        )
        if response.stop_reason != "pause_turn":
            return response
        messages.append({"role": "assistant", "content": response.content})
        if response.container:
            container_id = response.container.id

    return response
```

At the cap it returns the last response, still paused. Either way, the return value holds only the turn's final part. Resumable Messages (beta) requests need a resumption token instead.